**Content review process: the five-step listing**

The content review process is an example feedback loop for an Agent Skill without code on Claude Platform. It has Claude draft against a style guide, review with a three-item checklist, and revise until every requirement is satisfied before saving.

```markdown
## Content review process

1. Draft your content following the guidelines in STYLE_GUIDE.md
2. Review against the checklist:
   - Check terminology consistency
   - Verify examples follow the standard format
   - Confirm all required sections are present
3. If issues found:
   - Note each issue with specific section reference
   - Revise the content
   - Review the checklist again
4. Only proceed when all requirements are met
5. Finalize and save the document
```

Step 3 holds the loop, and step 4 is the gate in front of the final save.